**Checking whether members have the newest Plugin version**

A version of a Plugin saved in claude.ai can sit waiting for its content scan while members keep receiving a different version. To detect any such gap in a Claude Enterprise organization, compare two fields in the Plugins API's Plugin object: the newest version is `latest_version_id`, and the one claude.ai delivers to members is `served_version_id`. Unequal values mean the newest version is not being served. Claude Console and HIPAA-readiness organizations cannot use this API.